**Comparing three groups of GIS Cloud MCP server tools**

The GIS Cloud plugin in the Claude marketplace connects Claude to a cloud geographic information system (GIS) through an MCP server, which exposes named tools. Sorting those tools by the verb in their names gives three groups: tools that read, tools that create or modify, and tools that delete.

**Reading.** The `get_` tools include `get_attribute_stats`, `get_bookmark`, `get_current_user`, `get_datasource`, `get_feature` and `get_form`.

**Creating and modifying.** Seven listed tools begin with `create_`: `create_bookmark`, `create_feature`, `create_form`, `create_layer`, `create_map`, `create_table` and `create_table_row`. Three more alter or link objects: `add_table_columns`, `bind_form_to_layer` and `bulk_update_features`.

**Deleting.** Eight listed tools begin with `delete_`: `delete_bookmark`, `delete_feature`, `delete_file`, `delete_form`, `delete_layer`, `delete_map`, `delete_table` and `delete_table_row`.

The create and delete groups line up closely. Bookmarks, features, forms, layers, maps, tables and table rows each have both a `create_` tool and a `delete_` tool, and the delete group adds `delete_file`. Bookmarks, features and forms appear in all three groups, since each also has a `get_` tool.

What separates the groups in practice is approval. GIS Cloud's marketplace listing says that the server uses a propose-confirm model, under which every write needs the user's approval. It also says that destructive actions are clearly flagged. A request to build a map and a request to remove one are therefore both changes that the user confirms, with the flag reserved for destructive actions. The listing adds that the server reaches the user's data through account-scoped OAuth access, meaning that authorization is tied to the account.